A museum's developer sets up a cataloguing agent and fills in only the type of its team setting, expecting everything optional to stay off. Later the agent launches a background job involving many agents.

This is the default in Claude Managed Agents (beta). On `client.beta.agents.create()`, a `multiagent` block of type `multiagent_20261001` gives every omitted member its default: `workflows` enabled, `subagents` enabled, `advisor` disabled. The bare block `{"type": "multiagent_20261001"}` therefore turns on dynamic workflows, programs the agent writes to run many agents in phases.

If the museum wants them, the recommended form states it openly (Python):

```python
multiagent={"type": "multiagent_20261001", "workflows": {"type": "enabled"}}
```

If it doesn't, it writes `"workflows": {"type": "disabled"}`. Every agent in a run uses tokens, so workflows call for a session budget. Amazon Bedrock accepts only the older `coordinator` type.